**Q: One of my customers looks ready to buy more seats. Am I right that the Common Room call-prep guide wants me to open with what they've already gotten from the product before I bring up buying more?**

That's correct. For an Expansion conversation, the call-types guide in the Common Room plugin's call-prep skill says to lead with usage data demonstrating value already delivered. The goal it sets is to identify and close an upsell, a cross-sell or a seat expansion. Beforehand, it advises finding the product areas with the highest recent adoption, along with any emerging teams or use cases. The expansion itself should then be presented as a natural next step tied to the customer's business outcomes.